**Q: Launch dates move when I'm not watching the tracker. Does the claude-for-legal Product Counsel Plugin do anything on its own, or only when I type a command?**

It does both. The commands in Anthropic's claude-for-legal Product Counsel Plugin run when you invoke them, but the plugin also includes a scheduled agent called launch-watcher. By default it runs daily. It watches the launch tracker (Jira/Linear) for upcoming launches that likely need legal review, filtering tickets with launch dates in the next 30 days. The filter follows the calibration table, the record of what your company blocks and waves through that the plugin builds at setup.